A backup assistant for a photography studio breaks when a shell request from Claude arrives with no command in it. The developer's Python handler assumed that every request carried one.

Calls to the bash tool (`bash_20250124`) come in two forms: a `command` to run, or `restart` set to `true`. The handler should walk through `response.content`, pick out blocks whose `type` is `"tool_use"` and whose `name` is `"bash"`, and check for a restart first:

```python
for content in response.content:
    if content.type == "tool_use" and content.name == "bash":
        if content.input.get("restart"):
            bash_session.restart()
            result = "Bash session restarted"
        else:
            command = content.input.get("command")
            result = bash_session.execute_command(command)
```

`bash_session` is the application's own wrapper around a long-lived bash process. Its `restart` method kills the process, waits for it to exit and starts a replacement, while `execute_command` runs a command and returns the output. Either way, `result` goes back to Claude.